Enforcement actions are the restrictions and bans that Anthropic can place on a single Claude Platform user profile, the record that stands for one of your end customers. For as long as an action is open, Anthropic can refuse inference requests that carry that profile's ID, either some of them or all of them. Requests made for your other end customers aren't affected by it.